Kenji built a chart that adds up tokens across the traces of his translation agent, which uses the Claude Agent SDK. A few spans have a duration and a model name but no token numbers, and his aggregation script crashes on them.

This is expected behavior in the Agent SDK's OpenTelemetry traces. A `claude_code.llm_request` span wraps each call to the Claude API, and token counts are recorded when the underlying API request returns usage data. A request that failed or was aborted may have a span that omits token counts, even though durations and model names are still recorded.

Kenji's script should treat token counts as optional on a span and handle their absence. Tracing is in beta, enabled with `OTEL_TRACES_EXPORTER` plus `CLAUDE_CODE_ENHANCED_TELEMETRY_BETA=1`, and span names and attributes may change between releases.